**Where does accumulation go when events arrive through a callback?**

On an asynchronous client of the Anthropic Java SDK, Claude's stream events reach your code through a callback. That callback is the place to record them, taking over the role that `peek()` has in synchronous code. Recording and text extraction fit in one chain. The complete `Message` should be requested only once the stream is over, so a wait goes in between. The pieces are a `MessageAccumulator` inside `subscribe()`, followed by `.onCompleteFuture().join()`, followed by `message()`.

```java
MessageAccumulator messageAccumulator = MessageAccumulator.create();
client.async().messages()
    .createStreaming(createParams) // a MessageCreateParams
    .subscribe(event -> messageAccumulator.accumulate(event).contentBlockDelta().stream()
        .flatMap(deltaEvent -> deltaEvent.delta().text().stream())
        .forEach(textDelta -> IO.print(textDelta.text())))
    .onCompleteFuture()
    .join(); // wait here
Message message = messageAccumulator.message();
```